Onboarding automation at an architecture studio pushes starter instructions to each new project channel in Slack. Its parser crashes on some channels, because the change record names an item the team never configured.

The item is `is_virtual`, which the Activity Feed can add to `updated_fields` in a Claude Tag `ccr_agent_updated` event, next to the settings that really changed. Claude Tag's API is in beta for Claude Enterprise organizations only. `is_virtual` isn't a setting. It signals that, before your API request, nobody had stored a setting or attached a Bundle there.

Expect it on a channel that had no settings at setup, for instance one set up by Claude's first use, by a person adding Claude, or by the API. It also appears for a workspace where Claude was never used, unless connecting its Enterprise Grid set it up. The parser should skip it or treat it as that signal.